A team running an incident-summary bot for a logistics company moved it to Claude Opus 5.6 through the Claude API. Dispatchers now complain that the summaries read like telegrams, full of fragments they have to decode. The system prompt, written long ago, still tells the model to drop grammar to save space.

That instruction is the first thing to examine. When Claude Opus 5.6's writing is hard to follow, the fix is to delete outdated style rules from the system prompt, and a rule that trades grammar for brevity is a typical example. In Anthropic's testing, Claude Opus 5.6 wrote more naturally once such rules were gone, and the text became easier to read.

The team should apply the edited system prompt to new conversations only. Editing a system prompt mid-conversation can fail the prefix check and return a 400 error.